**Decision guide: choosing read scopes for a Zoom Contact Center viewer**

An app that only displays Zoom Contact Center data calls APIs associated with read scopes. A scope is the named OAuth permission an app requests, and the mappings below come from the classic OAuth scopes reference in the Zoom plugin for Claude.

**Will the app show flows?** Choose `contact_center_flow:read:admin`. It covers listing flows, getting or exporting a flow, listing entry points, listing one flow's entry points, and listing the flows for closures and for business hours.

**Will it show inboxes or their messages?** Choose `contact_center_inbox:read:admin`, which covers listing inboxes, getting an inbox, listing the messages of one inbox or of the account, and getting the inbox email notification list. Creating or updating an inbox, deleting inboxes or messages and updating an email notification belong to `contact_center_inbox:write:admin` instead.

**Will it show queues?** Choose `contact_center_queue:read:admin`. Beyond listing and getting queues, it lists queue agents, supervisors, templates, dispositions, disposition sets and scheduled callbacks availability, and it gets a queue's operating hours and inbox access queues. It also carries the APIs for listing and getting business hours, listing closures and getting a closure set, which `contact_center_operating_hours:read:admin` carries too.

**Will it show system statuses?** These sit under the preference scopes. `contact_center_preference:read:admin` lists and gets system statuses, while creating, updating and deleting one belong to `contact_center_preference:write:admin`.

**Will it show operation logs?** Choose `contact_center_operation_logs:read:admin`, whose one associated API is List operation logs.